**Still on a 4-series model and want customers to pay?**

Several 4-series models can have their Claude API requests billed to a customer's Claude organization: `claude-opus-4-5-20251101`, `claude-opus-4-6`, `claude-opus-4-7`, `claude-opus-4-8`, `claude-sonnet-4-6` and `claude-haiku-4-5-20251001`. The same goes for `claude-opus-5`, `claude-opus-5-5`, `claude-opus-5-6`, `claude-sonnet-5`, `claude-sonnet-5-5`, `claude-sonnet-5-6` and `claude-haiku-5-5`, along with `claude-fable-5`, `claude-fable-5-1`, `claude-fable-5-2`, `claude-mythos-preview`, `claude-mythos-5`, `claude-mythos-5-1` and `claude-mythos-5-2`. Together these make up the supported models for Linked billing, which is in beta on the Claude API.